**`/legal-response`: details for a discovery hold**

The `/legal-response` skill in Anthropic's Legal Productivity Plugin drafts discovery holds, also called litigation hold notices, from templates. Before filling one in, Claude is told to collect five details from the user: the matter name and reference number; the custodians, meaning the people who need to preserve; the scope of preservation, covering date range, data types and systems; the outside counsel contact; and the effective date. The inquiry type is `hold` or `discovery-hold`.

```
/legal-response hold
```